**Reusing one file across several Claude API calls**

*I want to use the same document in lots of separate requests to Claude. Is there somewhere I can upload it, rather than dealing with it from scratch each time?*

The Files API is built for this. It is the part of the Claude API that uploads and manages files for use across multiple API calls. Both methods below share one path under `https://api.anthropic.com`:

```
POST /v1/files
GET /v1/files
```

For your document, upload it through the Files API and then use it across the calls that need it. The Files API is not among the Claude API's beta APIs, which are Agents, Sessions and Environments.